# Practice problems: choosing the next Claude API request

In these exercises a server tool is one that the Claude API runs (`server_tool_use` blocks), and a client tool is one that your code runs (`tool_use` blocks).

**Problem 1.** A response ends in a `server_tool_use` block for `web_search` with no result, and `stop_reason` is `pause_turn`. Which `tool_result` blocks do you owe?

*Answer.* None are owed. A paused turn never has a client call waiting, so you send the assistant content back as it came, with the same tools. If the request enables Resumable Messages (beta), use the resumption token.

**Problem 2.** A colleague's loop looks for client `tool_use` blocks to answer inside its `pause_turn` branch. Will it find any?

*Answer.* It will not. When Claude stops to call your tools, `stop_reason` is `tool_use`, and the continuation is the response plus a new user message of client `tool_result` blocks.

**Problem 3.** Claude called `web_fetch` directly together with your `run_command` tool. While the command ran, the end user typed "Also check disk space." Can that text follow the `tool_result` block in the same message?

*Answer.* It cannot. A trailing block tells the API that the assistant turn is over while the fetch is still unresolved, and the request fails with a 400 `invalid_request_error` such as:

```text
`web_fetch` tool use with id `srvtoolu_01HxbWnMRmbWyMfUtJKC45rA` was found without a corresponding `web_fetch_tool_result` block
```

**Problem 4.** Where does that extra request go?

*Answer.* Hold it, send a user message that contains only `tool_result` blocks, and let the turn complete. The text then goes out as a separate user message.